**Q: I'm wiring up the judge for my merchant agent's eval suite. What do I send it, and what happens when a conversation is too long to fit?**

The commerce-evals skill in the commerce-builder plugin (anthropics/commerce-agents) sends a case's `rubric` to a judge with one call per dimension. Its examples of dimensions are budget respected, no invented availability, and trade-off stated. Each call returns structured output with a verdict and a reason. The transcript is passed as quoted material, with tool results and component payloads included. When the transcript exceeds the judge's window, truncate it from the start so the graded turn survives, and record the truncation on the outcome.